**Why the Agent tool declines to spawn another subagent**

When a Claude Code session already has its allowed number of subagents running, the Agent tool won't spawn one more. That allowance is 64 by default on your machine and drops to 32 if memory is 4 GB or less; releases older than v2.1.349 could default to as few as 20. Since v2.1.217, the number can be changed through `CLAUDE_CODE_MAX_CONCURRENT_SUBAGENTS`. Only a positive whole number in plain digits counts, so `0` or a word has no effect.

```json
{
  "env": {
    "CLAUDE_CODE_MAX_CONCURRENT_SUBAGENTS": "100"
  }
}
```